A workshop facilitator is getting ready to run a session where attendees build an equity research desk on Claude Managed Agents. Several files in the app are deliberately unfinished, and she wants to know whether completed copies exist so she can check attendees' work.

They do. The Research Desk workshop, in Anthropic's GitHub repository anthropics/cwc-workshops, leaves parts of its app as numbered `TODO(workshop-N)` stubs for participants to fill in. The `research-desk/solutions` folder holds finished versions of those files, and each one keeps the same path it has in the app. The completed `src/lib/provision.ts`, for example, sits at that same path inside the solutions folder, so she can line it up directly against an attendee's copy. The workshop is sample code that is not maintained and does not accept contributions.